The deterministic subagent caps in Claude Code and the Claude Agent SDK limit how far a model can delegate to helper agents. There are three:

- `CLAUDE_CODE_MAX_SUBAGENT_SPAWN_DEPTH`, an environment variable for depth
- `CLAUDE_CODE_MAX_CONCURRENT_SUBAGENTS`, an environment variable for concurrency
- `max_budget_usd`, the SDK's option for spend, written `maxBudgetUsd` in TypeScript

Older versions of Claude Code lack these caps. Update Claude Code, along with any pinned SDK, before the harness is pointed at Claude Opus 5.